Fixes proposed by the Configuration Interaction Audit, stage 3 of the Claude Security plugin's attack-surface-analysis skill, must not change behavior for any valid configuration. The audit defines a compatibility break as a fix that rejects a configuration the program previously accepted. Such a fix is not dropped: Claude is told to write it all the same and to mark it in the report as a break, leaving the user to weigh it.